# A deny-everything test with surprising results

A QA engineer at an airline caterer points Claude at a stub server that refuses everything, uploads five test files, and expects five requests and five refusals. Only two requests arrive, and one file goes through.

Inference hooks (Claude Enterprise only) don't send a file frame to the AI security server for every upload. File checks are in beta, only organizations with **Check files** on receive file frames, and three cases skip the server:

- Anthropic can refuse a file itself with no frame, for example one over the organization's size limit.
- A file can proceed with no frame, for example one that a file check doesn't cover.
- If Anthropic has to send content and can't read the file, no frame is sent and the **Failure handling** setting decides the file.

The test plan needs a separate expected result for each case. **Test connection** sends no file frame either.